**From a requested edit to a changed file**

For an edit that Claude requests to reach the disk, four pieces of application code have to exist. Something must read, write and modify files, which comes from initializing the editor. Something must pick the right operation for each call based on its command type. Security measures must validate and check what is about to happen. Finally, the application must go through Claude's responses, pull out the tool calls and handle them. These four pieces, built in that sequence, are the implementation steps for the Claude API text editor tool, `str_replace_based_edit_tool`.